On Monday morning, an application security analyst named Farid finds that a document his team relied on is gone from their Claude Security project. He wants to know who removed it so that he can ask whether it was intentional.

The Claude Compliance API activity feed answers this. Removing a knowledge document from a Claude Security scan project is recorded as `claude_security_knowledge_document_deleted`, a `ClaudeSecurityKnowledgeDocumentDeleted` object:

```http
GET /v1/compliance/activities?activity_types[]=claude_security_knowledge_document_deleted
```

The activity gives `actor`, `memory_id` (the deleted document, such as "mem_..."), `scan_project_id` (the project that it belonged to, such as "spj_...") and `workspace_id`. One exception affects the search: `memory_id` is empty when the deletion did not return the document's ID. Matching on the document ID alone could therefore miss the event, so Farid looks through the deletions for his `scan_project_id`.